When a research project hits a crisis, one strategy is to repair what went wrong and improve the project at the same time. It rests on treating crises as both inevitable ("don't be surprised") and opportune ("don't waste them"). In the scientific-problem-selection skill, found in the Bio-Research plugin of Anthropic's knowledge-work-plugins repository, this stance is called the "Adversity Principle".